# Briefing for Reviewers: The Client-Report Skill

**What it is.** The `client-report` skill ships in the meeting-prep-agent plugin of Anthropic's anthropics/financial-services repository on GitHub, at `plugins/agent-plugins/meeting-prep-agent/skills/client-report/SKILL.md`. It produces client-facing performance reports, suitable for quarterly or annual distribution, that combine portfolio returns, allocation breakdowns and market commentary.

**How a report is built.** The workflow moves through eight steps: report parameters, performance summary, allocation overview, holdings detail, market commentary, activity summary, planning notes and output.

**What the document contains.** The report structure has nine parts, and six of them share a name with a workflow step: performance summary (1-2 pages), allocation overview with charts (1 page), holdings detail (1-2 pages), market commentary (1 page), activity summary (1 page) and planning notes (1 page). The other three frame that material. A cover page with client name, period and firm logo comes first, a one-page executive summary comes second, and a page of disclosures and disclaimers comes last.

**What stays fixed and what varies.** The skill asks for consistency across clients through a standard template. It also asks that the amount of detail suit the individual, noting that "some want every holding, others want a one-page summary".

**Where approval comes in.** When a template is new, the skill calls for a review for compliance approval before that template is distributed for the first time. The repository's README adds a general condition: its agents draft work product for a qualified professional to review, and users are responsible for verifying outputs and for complying with the laws and regulations that apply to their firm.